**Enterprise security and AI in a messaging platform**

For enterprise security, AI that searches and summarizes workplace conversations in Slack kept to two kinds of permissions: those on content and those on channels. Anthropic's case study states the result as "Respected content and channel permissions for enterprise security." The features in question are Slack's AI features, which are built on Anthropic's Claude models.